Flipping the switch off and back on has done nothing for Sergei. The self-hosted Managed Agents server at his tile factory crashed in the middle of a review of the order-entry agents, and no new review will begin.

The review is a risk detection check, a pass over agent sessions that flags high-risk ones. When the server crashes during a check, that check blocks new ones. While it does, the server log can show `waits for an open run`.

Turning risk detection off and on doesn't clear the leftover check, so the remedy is to wait. It clears 20 hours after it started, counted from the start of the check and not from the crash. Sergei's check started at 2:00 AM, which puts the clearing time at 10:00 PM the same day.